Priya, a developer new to healthcare software, keeps finding a ten-digit field next to every doctor's name in her test data. She wants to know what the number is, and whether Claude can query the official system behind it while she works.

The field is the National Provider Identifier (NPI), a unique 10-digit identification number required under HIPAA for covered healthcare providers in the United States. Claude reaches the official system through the NPI Registry connector, which provides programmatic access to the Centers for Medicare & Medicaid Services (CMS) NPPES NPI Registry API v2.1. NPPES stands for National Plan and Provider Enumeration System. With the connector set up, Priya can ask Claude to validate NPI numbers, retrieve provider information and search the registry. A first prompt could be "Validate NPI 1043248818 and show me their credentials and specialty."